**Timeline of a Session: The Cross-Event Test Counter in Claude Code Hooks**

The hook-development skill of the plugin-dev toolkit (anthropics/claude-plugins-official) shows in its advanced reference how hooks on three different events can cooperate through temporary files. The sequence runs as follows.

**1. SessionStart.** A hook creates two counters, both set to zero.

```bash
echo "0" > /tmp/test-count-$$
echo "0" > /tmp/build-count-$$
```

**2. PostToolUse.** A second hook adds one to the test count when the tool is `Bash` and its `.tool_result` contains "test".

```bash
input=$(cat)
tool_name=$(echo "$input" | jq -r '.tool_name')

if [ "$tool_name" = "Bash" ]; then
  command=$(echo "$input" | jq -r '.tool_result')
  if [[ "$command" == *"test"* ]]; then
    count=$(cat /tmp/test-count-$$ 2>/dev/null || echo "0")
    echo $((count + 1)) > /tmp/test-count-$$
  fi
fi
```

**3. Stop.** The last hook reads the count. If it is zero, the hook blocks by sending a JSON decision to stderr and exiting with code 2.

```bash
test_count=$(cat /tmp/test-count-$$ 2>/dev/null || echo "0")

if [ "$test_count" -eq 0 ]; then
  echo '{"decision": "block", "reason": "No tests were run"}' >&2
  exit 2
fi
```

A smaller pattern in the same reference, called hook chaining via state, also relies on a temporary file but involves only two hooks. The first computes a risk level for a command and saves it in `/tmp/hook-state-$$`. The second reads that file, treats a failed read as "unknown", and on a value of "high" prints "High risk operation detected" to stderr and exits 2. The reference attaches a warning to chaining: it works only for sequential hook events, such as PreToolUse followed by PostToolUse, and not for parallel hooks.